**Our company tags files with Microsoft Purview labels like "Highly Confidential." Can we keep those workbooks away from Claude in Excel?**

Yes, if your organization is on an Enterprise plan. Claude for Excel, the add-in that brings Claude into Microsoft Excel, respects a setting in which your organization blocks chosen Microsoft Purview sensitivity labels in Claude. Once blocking is on, two things happen. Claude does not work with a workbook that carries a blocked label, and it does not upload an attached file that carries one. Both the open workbook and any attachment a user tries to add are therefore covered. Label blocking is an Enterprise feature, even though the add-in itself is also available on Pro, Max and Team plans.